**Q: We've got a few hundred Macs and Windows PCs. Do people have to download Claude Desktop one by one, or can IT push it out?**

IT can push it. Claude Desktop can be distributed through enterprise deployment tools, with a different package for each platform.

* **macOS**: deploy the `.pkg` installer through your mobile device management (MDM) tool. [Deploy Claude Desktop for macOS](https://support.claude.com/en/articles/12611117-deploy-claude-desktop-for-macos) describes the steps.
* **Windows**: deploy the MSIX package. [Deploy Claude Desktop for Windows](https://support.claude.com/en/articles/12622703-deploy-claude-desktop-for-windows) covers the enterprise options, which include silent installation.

Remember the firewall as part of the rollout, because the app loads its application code and user content from Anthropic CDN hosts that need to be allowlisted.